A ski-resort app that writes daily snow reports with Claude Opus 5.6 crashed on a rate limit, and its developer was surprised: the streaming call already sat inside a retry guard. That guard was `except ValueError`.

In the Anthropic Python SDK, an `except ValueError` around `client.messages.stream(...)` has one job, which is catching streamed tool JSON that the SDK could not parse. API errors are not `ValueError`. They propagate past that clause and are never retried by it. Handling them takes separate clauses for the SDK's own exception classes:

```python
except ValueError:
    json_retries += 1
    if json_retries > 2:
        raise
    continue
except anthropic.APIConnectionError:
    print("\nConnection lost. Please retry.")
    break
except anthropic.RateLimitError:
    print("\nRate limited. Please wait and retry.")
    break
except anthropic.APIStatusError as e:
    print(f"\nAPI error: {e.status_code}")
    break
```

These clauses follow the `try` that wraps the stream inside the app's `while True` tool loop.